**Questions and answers: the core wrapper and the types in Zoom's Video SDK for React Native**

These answers follow the React Native module map in the video-sdk skill of the Zoom plugin. That plugin is a partner-built Claude plugin for planning, building and debugging Zoom integrations, kept in Anthropic's knowledge-work-plugins repository on GitHub.

**What does the map put in the core wrapper?**

It names `native/ZoomVideoSdk` along with a set of provider/hooks modules. The provider is `ZoomVideoSdkProvider`, and the hooks are `hooks/useZoom`, `hooks/useSdkHandler` and `hooks/useSdkEventListener`.

**Which types and enums does it list?**

Three groups appear under that heading, where an enum means a fixed set of named values. The first is the join/init config types and the second is an event enum/type map. The third collects the enums for error, status, permission and resolution.

**Where do events show up?**

Events appear in two places. Among the core wrapper's modules there is `hooks/useSdkEventListener`, and among the types and enums there is the event enum/type map. A developer tracing event handling in a React Native app has one entry to note in each area.

**Are error enums part of the core wrapper?**

The map doesn't list them there. It places error enums under types and enums, on the same line as the status, permission and resolution enums. The join and init config types are likewise listed in that area and not beside `ZoomVideoSdkProvider`.

**Do these two areas cover the whole SDK as the map describes it?**

They are two of three. The map divides the Zoom Video SDK for React Native into the core wrapper, helpers, and types and enums, in that order, so the helpers stand between the two areas discussed here.